A camp organizer wants printable solutions for tomorrow's session and is unsure what file he will receive once a proof has been verified and polished.

With the math-olympiad skill from the anthropics/claude-plugins-official repository, the presentation pass, the step that rewrites a verified proof in its cleanest form, outputs a LaTeX-formatted proof. A PDF is conditional on his machine having `pdflatex`. Two scripts are involved:

```
scripts/check_latex.sh
scripts/compile_pdf.sh
```

The first tests availability: if `scripts/check_latex.sh` returns 0, `pdflatex` is available. In that case the skill also compiles the proof to PDF through `scripts/compile_pdf.sh`. When the check does not return 0, the condition for compiling is not met, and what he has is the LaTeX-formatted proof.